An operations analyst at an insurer is asked what it would mean if the company's phone line were answered by a bot and the caller were also a bot acting for a customer. Aaron Dignan, VP of Product & AI at Rocket Money, raised almost exactly this case when Anthropic interviewed him about Rowan, Rocket Money's financial assistant built on Claude.

Dignan predicted that "a genuinely interesting game theory" is coming. His scenario had an insurance company's bot, itself an AI agent, answering the phone while Rocket Money's agent places the call. He left the solution open, asking, "what is the most elegant way to solve that?" He added that he looks forward to seeing how Rocket Money applies pressure to the system and how the system reacts for the benefit of consumers.